**Do Python variables survive into my next request?**

*Longtime notebook user here. If Claude builds a pandas DataFrame with the code execution tool, can a later Claude API call still use it?*

That depends on how the state is held. First, reuse the container, the sandbox where the code runs: take `container.id` from a response and pass it in your later requests. A reused container keeps files. It also keeps Python variables when you use programmatic tool calling, the feature in which Claude writes a script that calls your tools from inside the container. Without that feature, count on files only, and have Claude save the DataFrame to disk. Containers persist for 30 days.